`/review <pr>` in Claude Code went back to being a fast single-pass review in version 2.1.202. The multi-agent review, run at a chosen effort level, uses a separate command:

```
/code-review <level> <pr#>
```

The same release improved an MCP error message. When a server config has `url` but no `type`, the error now suggests `"type": "http"` in place of the misleading "command: expected string".